Omar maintains a newsletter tool that sends drafts to `claude-haiku-4-5` through the Anthropic API. He counts the words in a draft with his own script, compares the result with the input count in the API's response, and wonders why he can't assume the two will match.

The API counts tokens rather than words. In tokenization, the first stage of processing, Claude breaks the input text into smaller chunks called tokens. A token can be a whole word, part of a word, a space or a symbol. In a simple illustration, "What is quantum computing?" splits into "What", "is", "quantum", "computing" and "?", so four words and a question mark give five tokens.

Thinking of each word as one token is a handy simplification. For the actual figures, Omar reads the usage part of the response, which counts input and output tokens.